# Code Review: An `ant` Setup Script for CI and Laptops

A pull request adds this script for Anthropic's `ant` CLI. The author wants to run it both in CI and on developer machines, where `ANTHROPIC_BASE_URL` names a company proxy.

```sh
ant auth login --no-browser
ant auth status || exit 1
ant models list
ant auth logout
```

**Line 1: split CI from laptops.** `ant auth login` is interactive and meant for development on your own machine. Even with `--no-browser`, it expects a code to be entered in the terminal. The CI path should authenticate with Workload Identity Federation, which is also the choice for servers and containers.

**Line 2: drop the exit check.** `ant auth status` tells you which credential source and profile won. It is purely a status report, and scripting against its exit code as a health check is a mistake.

**Line 4: clear the base URL first.** Logout deletes the tokens of the active profile, and `--all` deletes every profile. Starting with `ant` 2.9.0, logout revokes the tokens too. The revocation goes to the `base_url` saved in the profile, or, failing that, to `ANTHROPIC_BASE_URL`. With no saved `base_url`, our proxy would be handed the tokens. Replace the line with:

```sh
env -u ANTHROPIC_BASE_URL ant auth logout
```

**For teammates on PowerShell:** there is no `env` command. Use the following, and do so in a new window, because it clears the variable in the window where it runs:

```powershell
$env:ANTHROPIC_BASE_URL = $null; ant auth logout
```